A moving-company planner tells Claude each turn how much room is left in the truck. To avoid stale numbers, its code removes last turn's note before adding the new one. Deleting that text changes the prompt's prefix, so the Claude API's prompt cache is invalidated from that point on every request.

With the beta header `mid-conversation-system-clear-at-2026-08-21`, the planner sends the note as a turn-scoped system message marked `clear_at: "next_user_message"` and leaves it in the transcript instead of deleting it. This is available on the models that take mid-conversation system messages: Claude Opus 4.8, 5, 5.5 and 5.6, Fable 5, 5.1 and 5.2, Mythos 5, 5.1 and 5.2, Sonnet 5.5 and 5.6, and Haiku 5.5.

Without the beta, the note goes in a text block placed after the `tool_result` blocks in the user message. Earlier copies stay where they are, and each turn only appends a new one.